**Incident review: recipe importer fails after a model upgrade**

*What happened.* A cooking app converts pasted recipes into JSON through the Claude API. The team pointed the importer at `claude-opus-5-6` (Claude Opus 5.6), and every import began failing with a 400 error.

*Cause.* Each request ended with an assistant message containing only an opening curly brace, a prefill meant to push Claude straight into JSON. Claude 4.6 and later models, along with Claude Mythos Preview, don't support a prefilled partial message on the last assistant turn. The previous model was an earlier one that still allows it, which is why the code had worked. The sample assistant replies that appeared mid-conversation were never the problem, since only the final turn is restricted.

*Fix, step one.* The team deleted the brace and described the wanted fields in the prompt. Asking first is worthwhile because newer Claude models can reliably match even complex schemas when told to, particularly when the application retries, so the team wrapped the call in a retry.

*Fix, step two.* The brace had also been suppressing introductory sentences. This line went into the system prompt:

```text
Respond directly without preamble. Do not start with phrases like 'Here is...', 'Based on...', etc.
```

A small post-processing function now trims any lead-in that still slips through. Directing Claude to place its output inside XML tags was the other prompt-level option considered.

*Follow-up.* The team opened a ticket to evaluate structured outputs, the Claude feature designed specifically to make responses follow a given schema. It would cover both jobs the brace had been doing, holding the format (JSON here, though YAML and classification are similar cases) and keeping preambles out.